The maintainer of a museum audio-guide scriptwriter has set aside a week to rewrite its tool-calling code, assuming a move from Claude Opus 5.5 to Claude Fable 5.2 means a new request format.

That rewrite isn't needed. Claude Fable 5.2 uses the same Messages API and tool use patterns as Claude Opus 5.5. The starting step, in Python, is the model ID:

```python
model = "claude-opus-5-5"  # Before
model = "claude-fable-5-2"  # After
```

Both models always think adaptively, meaning the model determines when and how much to think. Both also return a 400 error for forced tool choice. Those parts of working Claude Opus 5.5 requests therefore carry over. The week is better spent on what does differ, including required 30-day data retention, prefix checks, refusal categories, pricing and the default effort.